The Windows pilot went smoothly, but the video editors on Macs cannot connect Claude to their Microsoft accounts. Their sign-in ends with `AADSTS900971`, no reply address provided.

With the local Microsoft 365 connector, the on-device server built into Claude Desktop on 3P, this code means that the macOS broker redirect URI is not registered on the local-mode app, the Entra app registration dedicated to the connector. The broker is the operating system's identity broker, which handles sign-in with a system account picker. The administrator registers this URI on the app:

```
msauth.com.anthropic.claudefordesktop://auth
```

After she saves, the portal lists it under the **iOS / macOS** section. The similar-looking `msauth.com.anthropic.claudefordesktop.helper://auth` is not used by Claude Desktop and should be removed if the registration lists it.